**Request and response shape of `user_preferences`**

`GET /v1/compliance/organizations/{org_uuid}/user_preferences` is a beta Claude Compliance API endpoint for Claude Enterprise organizations only. It takes a Compliance Access Key with `read:compliance_user_data` in `x-api-key`, plus an `anthropic-version` header. In cURL, with `{org_uuid}` replaced by the organization's `uuid`:

```bash
curl "https://api.anthropic.com/v1/compliance/organizations/{org_uuid}/user_preferences" \
  -H "x-api-key: $ANTHROPIC_COMPLIANCE_ACCESS_KEY" \
  -H "anthropic-version: 2026-10-21"
```

The body holds `data`, `has_more` and `next_page`. Each record in `data` has a `user` object (`id` and `email_address`), `conversation_preferences` and `cowork_global_instructions`.